What a person does in their own Claude account can break token refreshes in a third-party app that uses Sign in with Claude, a beta service. They might remove the app's link on claude.ai, or they might click **Log out of all devices** there. After either action, a refresh that worked before can be rejected with the error `invalid_grant`. The app then treats the user as signed out and sends them to sign in again with offline access, the approval that lets it keep its access. If it stores tokens per device, the user should start that sign-in.